`CMA_WEB_TOOLS__ALLOWED_DOMAINS` and `CMA_WEB_TOOLS__BLOCKED_DOMAINS` correspond to `web_tools.allowed_domains` and `web_tools.blocked_domains` on a self-hosted Claude Managed Agents server. The first is an allowlist: the only domains that agents can read through the `web_search` and `web_fetch` tools. The second is a blocklist: domains that no agent can read through those tools. Neither comes with a default value, and the two are alternatives, so a server's configuration sets one of them and not both.